A base palette of 4–6 named hex values is one of four items in a short design plan drawn up before any code. The others are the typefaces with their roles, a layout concept explored through ASCII wireframes and one-sentence prose descriptions (including whether content is left aligned, center aligned or justified), and the principles that make the page unique. Together, color, type, layout and principles form a compact token system, which is the first of two passes that the frontend-design skill in anthropics/claude-plugins-official prescribes for Claude.